Porting a game's save system takes Devon several days. Each evening he pastes Claude's remaining steps into a notes app, because he worries that the plan will be lost when the long conversation gets compacted. Each morning he expects to set up his view again.

The Claude Code task list covers both concerns in a session that has the task-tracking tools. This list is the to-do checklist Claude builds for multi-step work. Its tasks persist across context compactions, which helps Claude stay organized on larger projects.

The view carries over as well. Devon expands the list with `Ctrl+T` and leaves it expanded. The next time he launches into a session that still has tasks, Claude Code restores the expanded view. That applies when he returns with `--resume` or `--continue`:

```
claude --continue
```